Oskar's reverse proxy at a shipping firm picks a backend from `x-forwarded-host`. He adds that header to the request that points Claude spans at his collector, the request is rejected, and he considers spelling it `x_forwarded_host` to get around the problem.

The underscore spelling is rejected too. The Claude API refuses reserved names in the `headers` map of a telemetry destination, which is the OpenTelemetry endpoint registered with the beta `POST /v1/organizations/telemetry_destinations`. Examples of reserved names are `host`, `cookie` and `user-agent`, along with names that start with `content-`, `proxy-`, `x-forwarded-` or `anthropic-`. For this check, `_` in a name counts as `-`, so `x_forwarded_host` is treated as `x-forwarded-host`.

Oskar needs a routing header with a name that isn't reserved. The collector's `authorization` header is the typical use of `headers`.